Settings for a Linux Zoom Meeting SDK app can be written in JSON instead of `key: "value"` lines. In that form, the Zoom plugin's Linux reference lists `meeting_number`, `token`, `meeting_password` and `recording_token`, plus `remote_url` for an auth endpoint and two web-service flags whose values are quoted strings:

```json
"useJWTTokenFromWebService": "false",
"useRecordingTokenFromWebService": "false"
```

This partner-built plugin, kept in anthropics/knowledge-work-plugins, names the JSON file `config.json` and offers it as the alternative to `config.txt`.